Matching a webhook event to the multiagent thread behind it became possible from the event itself on June 9, 2026. In Claude Managed Agents, the events in question are those named with the `session.thread_*` pattern. On that date they started to include an identifier for the thread that triggered them, so a handler had one field to check: `session_thread_id`.